Haiku, Sonnet, and Opus are the Claude models to consider when setting test requirements for Agent Skills, the instruction directories that an enterprise deploys for its workflows. Skill effectiveness varies by model. An organization should therefore require that each Skill be tested across whichever of these models it uses.